Ingrid, a data engineer in Oslo, is designing a warehouse table for Claude Code activity. She needs columns for when the usage happened, which organization owns it and what environment developers worked in, and she had planned to stamp rows with her server's local date.

Every record in the Claude Code Usage Report, the beta Claude API endpoint `GET /v1/organizations/usage_report/claude_code`, supplies all three values:

```json
"date": "2025-08-08T00:00:00Z",
"organization_id": "12345678-1234-5678-1234-567812345678",
"terminal_type": "iTerm.app"
```

`date` is the UTC day that the metrics cover, written as an RFC 3339 timestamp at midnight UTC, so it marks a whole day rather than a moment of activity. `organization_id` identifies the organization that owns the Claude Code usage. `terminal_type` gives the type of terminal or environment where Claude Code was used. Ingrid stores `date` as a UTC day and drops the local stamp.